According to its Claude marketplace listing, the AWS Transform plugin puts every transformation through a strict workflow of four steps: assess → plan → transform → validate. The order is fixed, beginning with an assessment and ending with validation. The listing gives the reason for the strict sequence as making sure that nothing is skipped.